**Which thread failures still need your own code**

Developers deciding how much error handling to write for a Claude API message thread (beta) can count on one automatic step and should plan for two gaps. The automatic step: after a 404 coded `thread_not_found`, the full conversation is resent once in a create request, with earlier turns' `cache_control` breakpoints removed. The first gap is that this request can carry a response that stopped with `schema_enforcement_failed`. The second is that a continue request whose stream dropped is not retried. This describes the behavior of the SDK thread helper.